# Decision guide: how should Claude Code name models to your cloud provider?

An administrator deploying Claude Code on a third-party provider can leave model IDs unmapped, pin one ID per family, or map each version. These questions separate the options.

**Is Claude Code's own resolution enough?** On Amazon Bedrock, Google Cloud's Agent Platform, and Mantle, an Anthropic model ID that has no `modelOverrides` entry resolves to a provider-specific ID, provided the provider supports that model version. Mantle needs care because it supports only a subset of versions. For an ID outside the subset, Claude Code sends Mantle the raw ID with no mapping, unless a `modelOverrides` entry covers it.

**Do you need one model per family?** Set a family-level variable such as `ANTHROPIC_DEFAULT_SONNET_MODEL`. Each `ANTHROPIC_DEFAULT_*_MODEL` variable holds a single ID for its family alias.

**Do two versions of one family need different destinations?** Use the `modelOverrides` setting, which pairs each Anthropic model ID with the string that Claude Code sends to the provider's API. This fits governance, cost allocation, and regional routing: Opus 4.7 and Opus 4.6 can each have their own Bedrock inference profile ARN, Agent Platform version name, or Microsoft Foundry deployment name.

**Can the two be combined?** Yes. Overrides apply to an Anthropic model ID given through `--model`, `ANTHROPIC_MODEL`, or an `ANTHROPIC_DEFAULT_*_MODEL` variable. A variable can therefore name the Anthropic ID and let the override map supply the provider's form:

```bash
export ANTHROPIC_DEFAULT_OPUS_MODEL='claude-opus-4-7'
```

Check client versions before relying on this. Before Claude Code v2.1.200, values from `--model` and those variables skipped the override map and reached the provider as typed.